**What Claude receives when it requests a refund too early (Python)**

A result with `status: "failed"` is what should come back when Claude, still working during an async tool call on the Claude API, asks for a refund that has no approval yet. An approved refund returns `"completed"` after a single payment whose amount and payee come from the application's record. The `issue_refund` function below does this with only an ID as input, and the agent loop copies its two fields into the `tool_result` block for that call.

```python
approved_refunds: set[str] = set()  # filled only by your approval system


def issue_refund(refund_id: str) -> dict[str, str]:
    # Runs when Claude calls the issue_refund tool.
    if refund_id not in approved_refunds:
        return {
            "status": "failed",
            "content": f"Refund {refund_id} has no approval on record. Nothing was paid.",
        }
    # Your payment code goes here. Pay each refund only once.
    return {"status": "completed", "content": f"Refund {refund_id} is paid."}


outcome = issue_refund("refund_2abc3def")
print(f"{outcome['status']}: {outcome['content']}")
```